**Archive versus delete in Claude Managed Agents: any difference in what I hear about workflow runs that were still open?**

There is, assuming the request succeeds (either one might return 400 while a run is open).

A successful **archive** ends each open workflow run, meaning each unfinished execution of the agent's multi-agent program, with `{"type": "stopped"}`. The run's `workflow_run.status_ended` doesn't arrive on the event stream, and neither does the `workflow_run.phase_ended` of a phase that was still open. List the session's events to read them.

After a successful **delete**, no `workflow_run` event reports that the session's runs ended. A client that blocks until it sees `workflow_run.status_ended` has to mark those runs as finished itself. Both behaviors apply to the Claude Managed Agents beta.